Emailing the operator of every authorization server to ask for a client ID has become a weekly chore for Hana, who develops an MCP client for freelance translators. She wants the client to introduce itself to servers it has never met.

A Client ID Metadata Document (CIMD) does this in MCP authorization. Hana's client uses an HTTPS URL as its `client_id`, and she hosts a JSON document at that URL. When the authorization server receives an authorization request, it fetches the document and validates it.

Three rules apply:

- The URL must use `https` and contain a path, such as `/oauth/client-metadata.json`. A bare domain isn't enough.
- The document must contain at least `client_id`, `client_name` and `redirect_uris`.
- The `client_id` inside the document must match the URL exactly.

The approach works with authorization servers that support CIMD.